**A top-to-bottom tour of a FastMCP server file**

This tour arranges advice from the Python guide in Anthropic's mcp-builder skill by where it would land in a server file. FastMCP is the framework in the official MCP Python SDK.

**At the top** come imports, grouped into standard library, third-party and local. Module-level constants are named in UPPER_CASE, like `API_BASE_URL` in the guide's complete example.

**Next** are the shared helpers. The guide requires composability and reuse, so common functionality is extracted: one API client for HTTP requests, centralized error handling, composable business-logic functions, and shared markdown or JSON field selection and formatting. Inside such helpers, resources that need cleanup use `async with`, as in `async with httpx.AsyncClient() as client:`, and error handling favors a specific type like `httpx.HTTPStatusError` over a generic `Exception`.

**Then** comes the lifespan, where needed, which manages what lives as long as the server does. An `@asynccontextmanager` function from `contextlib` opens a database connection, loads configuration, yields both in a dict and closes the connection on shutdown.

```python
@asynccontextmanager
async def app_lifespan():
    db = await connect_to_database()
    config = load_configuration()
    yield {"db": db, "config": config}
    await db.close()

mcp = FastMCP("example_mcp", lifespan=app_lifespan)
```

**The tools** follow, calling those helpers instead of repeating their work.

**At the bottom**, under `if __name__ == "__main__":`, the run call selects one of FastMCP's two main transports. A bare `mcp.run()` starts the default, stdio. A call such as `mcp.run(transport="streamable_http", port=8000)` starts Streamable HTTP.